Why would a lengthy Claude API call end in a failure or timeout with nothing received from Anthropic? One cause lies in the network path: some networks cut idle connections, and the time they wait before doing so varies. The socket setting that can soften this on some networks is TCP keep-alive. Who turns it on depends on the client. The Anthropic SDK sets the option itself, while a direct integration leaves it to the developer.